Giving Claude tasks in voice mode is in beta on four plans: Pro, Max, Ultra and Team. The feature, announced by Anthropic on December 11, 2026, lets a user ask Claude aloud to make or update documents, presentations and spreadsheets while continuing to talk. These tasks count toward the user's usage limits.